**We've built on the first-party Claude API for years and are considering Amazon Bedrock. I'd expect a different request format there. Is that so?**

Not with the Claude in Amazon Bedrock (`bedrock-mantle`) endpoint. On April 7, 2026, the Messages API became available on Amazon Bedrock in research preview at `/anthropic/v1/messages`, and it uses the same request shape as the first-party Claude API. It runs on AWS-managed infrastructure with zero operator access.

At that research preview launch, the endpoint was available in `us-east-1`, and customers requested access through their Anthropic account executive. Those conditions describe the start only. On April 16, 2026, Claude in Amazon Bedrock opened to all Amazon Bedrock customers, with Claude Opus 4.7 and Claude Haiku 4.5 available self-serve in 27 AWS regions.